A freelance installation artist keeps his project files, sketches and other software on one laptop. He wants to know how far an AI assistant could reach if he let it work on his interactive piece.

The listing for the TouchDesigner plugin in the Claude plugin marketplace addresses this directly. It warns that Claude gets full control of the project the user allows. The mechanism matters: Claude writes Python and runs it inside TouchDesigner on the user's own computer. In the listing's words, that Python "can reach your files, the network and other programs."

For the artist, allowing one project does not mean the code's reach stops at that project. The Python executes on his laptop, so his other files, his network and the other programs on the machine are within what the listing says it can reach.